# Meeting minutes: taking the NDA review Skill to Claude Platform on AWS

**Topic.** The team wrote `nda-review`, a custom Agent Skill (a directory with a `SKILL.md` file of instructions), and has been trying it in Claude Code. The product backend calls the Messages API on Claude Platform on AWS.

**1. Do the Claude API rules carry over?**
Yes. Cloud platforms that offer Agent Skills share the Claude API's Skills details. Two areas are exceptions: sharing scope, meaning how custom Skills are shared, and each platform's availability. Skills are stable on Claude Platform on AWS. *Action: Tomasz confirms the sharing scope for this platform before launch.*

**2. Can the backend pick the Skill up from the repository folder?**
Automatic discovery from the filesystem, with no API upload, is how Claude Code treats custom Skills. For the API, a custom Skill is created and uploaded through the Skills API, the `/v1/skills` endpoints. *Action: Ines adds an upload step to the release process.*

**3. Does a custom Skill need its own request format?**
No. Each item in `container.skills` identifies a Skill by `type` and `skill_id`. The uploaded `nda-review` Skill is listed just as the pre-built `docx` Skill is, so one code path serves both.

**4. Where does it run?**
It runs in the sandboxed container of the code execution tool, which the request must include. The container offers neither network access nor runtime package installation. *Action: Ines moves the clause library, currently fetched from an internal URL, into the Skill directory.*